**Q: I'm Project Owner, so I have every Google Cloud permission needed for the EFS Cloud Storage bucket, yes?**

You're covered on the project, but not for policy changes. To set up Enterprise Frontier Safeguards (EFS) customer-owned storage on Google Cloud Storage (in beta), you need Project Owner on the project, or all four of these roles:

- `roles/storage.admin`
- `roles/cloudkms.admin`
- `roles/iam.roleAdmin`
- `roles/serviceusage.serviceUsageAdmin`

Changing organization policies takes a separate role, `roles/orgpolicy.policyAdmin`, granted on the Google Cloud organization. Project Owner doesn't include it, so arrange that role before the first part of setup, the check of your organization policies.